Both `callTool`, which executes a custom tool, and `approvedByUser`, which asks your user for a decision, gain a parameter in the TypeScript reference custom tool loop for Claude Managed Agents (beta). You write these functions yourself. The basic streaming loop passes only the tool name and input, while the reference loop adds an `AbortSignal`. Each function should stop once it aborts.

```typescript
// Basic streaming loop
await callTool(event.name, event.input);

// Reference loop
await callTool(call.name, call.input, signal);
await approvedByUser(call.name, call.input, signal);
```